**Q: Could the MCP Scientific Computing Interest Group build or take over a server for the chemistry package I use?**

No. Building or maintaining domain servers is out of scope for the Scientific Computing Interest Group of the Model Context Protocol (MCP) community. A domain MCP server here means an individual server for one particular software package, code or dataset, and the group's charter says that building such servers is not protocol work. These servers still matter to the group, which treats them as valuable inputs to its use-case gathering. If you or a colleague build a server for that chemistry package, what you learn from it can feed the group's search for gaps that might warrant an MCP extension or protocol improvement.